The cheapest run that can answer the question is the recommended form of any billed latency test on the Claude API. Timing a change spends real API money, so the expected cost is stated and approved first, and nothing billed runs without that approval. Once the spend is approved, the test is chosen to be as inexpensive as the question allows. Declining the spend does not end the work: latency analysis carries on with estimates in place of measured times.